**Why a customer can appear twice in a ranking**

A customer that shows up once under its own name and again as "Total for" that name is a parent customer, meaning one that has sub-customers or jobs. The two rows hold an identical amount, and the built-in top-customer list includes the pair. Taking them at face value duplicates the customer in rankings and inflates all concentration numbers. The report-builder skill of Anthropic's small-business plugin documents this behavior in the QuickBooks sales-by-customer summary.